**Q: No authority matrix or governance memo to upload. What will Part 1 of the corporate-legal interview ask?**

Without an uploaded authority document, Part 1 (company profile) of the cold-start interview in the corporate-legal plugin, from Anthropic's anthropics/claude-for-legal repository, asks what your company does and then goes through these items:

- the company name, or the name to use in outputs
- industry
- whether the company is private, public or a subsidiary of a public company
- primary jurisdiction of incorporation
- legal team size, whether just you or a team
- the escalation contact for matters needing someone more senior

Claude writes the answers to the `## Company profile` section of the plugin config.